In a fund's operations department, Claude already does a rebuilt workflow that is measured against a department target, and a staff member checks the output. The department head would like her people to stop checking everything and look mainly at exceptions.

Anthropic's guide "The AI Investment Firm" calls her current position "Department KPIs", the third level of its AI maturity curve. Departments at this level rebuild workflows as plugins or managed agents tied to a KPI (key performance indicator), and Claude does the work while a person checks it. Two conditions govern the move up. First, the evals (evaluations of the agent's work) must show that the agent meets the owner's standard. Second, governance must cover who publishes skills, what data each workflow reaches, and who owns the results. She needs both before advancing to the top level, "Core business processes".